An advisor in Claude Managed Agents (beta) is a model that the session's primary thread consults mid-turn for guidance while continuing to do the work itself. Use one when a single agent should carry out the task, with an advisor's judgment at key moments such as planning or a final review. Only the primary thread can consult the advisor. Consultations are billed at the advisor model's rates. Advisor models are not available on Amazon Bedrock.